**The `memory_store` resource entry in Claude Managed Agents**

A `memory_store` entry in a session's `resources` list attaches a memory store, a persistent directory of files, to a Claude Managed Agents session. The entry below, written for the Anthropic Python SDK, sets four fields: `type` is `"memory_store"`, `memory_store_id` identifies the store, `access` is `"read_write"` or `"read_only"`, and `instructions` describes the store to the agent. Memory stores are a public beta feature whose API may change before general availability.

```python
{
    "type": "memory_store",
    "memory_store_id": store.id,
    "access": "read_write",
    "instructions": "This customer's personal preferences.",
}
```